**The confirmation prompt for plugins that run on your computer**

Claude asks for confirmation first when you enable a plugin from a colleague that contains something that runs on your own computer. A local MCP server and a hook are two examples of such components. The prompt comes up during the normal step of opening a turned-off plugin and turning it on, which is what a recipient on a Team or Enterprise plan does with a plugin received through **Share**.